**File transfers with connectors: what the feature is and who has it**

A connector links Claude to an app you use. File transfers let whole files move across that link in either direction. Claude can upload a presentation it has just built to your cloud storage, or save a contract the app offers so that you can review it together. The feature is in beta. Pro, Max, and Ultra plans are receiving it gradually, Team and Enterprise plans have it off until an owner turns it on, and the Free plan will follow.

Three conditions decide whether a transfer is possible. The first is where you are working. Supported places are chats in the new Claude experience on the web, Claude Desktop, and Claude for iOS and Android, plus Claude Code in the terminal, in VS Code, and on the web. Incognito chats, scheduled tasks, and Claude Code sessions started with Remote Control are excluded.

The second condition is the app. It must be in the connectors directory, and its developer must have added file support. Custom connectors and MCP servers you add yourself don't qualify.

The third is the organization. Those unable to use file transfers include organizations with HIPAA settings, zero data retention, customer-managed encryption keys, Access Transparency, or an IP allowlist; organizations whose default workspace keeps data outside the US; organizations set up for FERPA; and Claude for Teachers accounts. Where an organization allows inference hooks, sending files isn't available.

Eligibility is separate from trust. A file that arrives from an app can contain text written to mislead Claude, so connect only apps you trust.